New customers can come from within Claude itself. A person adds a company's connector and signs up for the company's service at that moment with a Claude account. This applies to connectors that have a Verified listing, once the developer has asked Anthropic to turn on the sign-up dialog box. The feature that makes it possible is signing in with Claude, which is in beta.